**Q: We report on usage with the Anthropic TypeScript SDK, and my manager wants Claude Tag numbers split by user. Is there SDK support for that, and since when?**

There is. Version 0.124.0, released on 2026-09-04, added Claude Tag category and user breakdowns to usage reports. The user breakdown matches your manager's request, and the category breakdown came with it. If your project is pinned below 0.124.0, it predates both.

That release made another API change that you may run into while upgrading: it added support for sending a workspace ID on more endpoints than before.